A logistics company has an agent that reconciles freight invoices all day in one long conversation. The developer maintains homemade code that trims old messages, and sometimes a carrier's special rate agreed on in the morning is gone by afternoon.

For a long-running agent like this, Claude Platform suggests using compaction and the memory tool together. Compaction automatically summarizes the conversation on the server when it nears the context window limit, so the active context stays small with no client-side bookkeeping. That replaces the trimming code. The memory tool lets Claude write files under `/memories` that the application stores, and it preserves whatever must survive summarization, such as the exact rate. The developer can steer what gets saved with a prompt line like "Only write down information relevant to carrier rates in your memory system." The application still implements the handler that runs the file operations.